The CMEK key check is a test that Anthropic runs on a customer-managed encryption key (CMEK). On Claude Platform and Claude Enterprise it has three triggers. Anthropic checks the key when you verify it, when you attach it to a workspace, and when you view it on claude.ai. Each run adds four expected access-denied errors to AWS CloudTrail, whichever of the three actions started it.